**Is there a thinking surcharge on the Claude API?**

*I'm estimating costs before turning thinking on for the Claude API. What's the per-token price for the reasoning part, and do I pay extra for the summary?*

You won't find a dedicated rate, because thinking has no price of its own. Thinking is the reasoning Claude does before answering, and each token spent on it is charged as an output token at the model's output price. That charge applies whether the response shows the reasoning or keeps it hidden. Producing the summary of that reasoning costs nothing. For your estimate, add the expected thinking tokens to the expected answer tokens and multiply the sum by the output rate of the model you plan to call.